**Q: Is there a cap on how deeply code can nest in a Claude Code mod? And can I catch it before starting a session?**

Yes to both. A file in a mod's hooks module can't nest scopes more than 2,000 deep. Scopes include functions, blocks and loops. A file that goes past the limit stops the module from loading, and Claude Code writes a line with the mod's name, `hooks module did not load:`, the file, and this reason:

```
code nested too deep to scan: more than 2000 scopes
```

`claude plugin validate` reports the same reason, and it runs from your shell without a session:

```bash
claude plugin validate ./first-mod
```

The fix is to rewrite the code in that file so its scopes nest less deeply.